`CLAUDE_STREAM_IDLE_TIMEOUT_MS` is an environment variable that was added in Claude Code 2.1.84. It configures the threshold of the streaming idle watchdog in Claude Code, Anthropic's agentic coding tool for the terminal. When the variable is left unset, the threshold stays at its default value of 90 seconds.

```
CLAUDE_STREAM_IDLE_TIMEOUT_MS
```